**Q: Polling interval in the Westlaw Deep Research skill: fixed or server-driven?**

The status response supplies it. While research is neither complete nor failed, the `cocounsel-legal:deep-research` skill in the CoCounsel Legal plugin tells Claude to read the `next_action_poll_backoff_ms` field from the latest status response, sleep for that duration, and then poll again. The value is given in milliseconds, and the wait is done with a Bash `sleep`.

One adjustment applies when progress stalls. If the response's `percent_complete` field has not changed across two consecutive checks, Claude is told to add 5 seconds to the sleep. The check being repeated is:

```
legal_research_check_deep_research_status(conversation_id)
```